**Mixing hand-written tool change blocks with the Ruby runner's helper methods**

*My code already appends `tool_addition` and `tool_removal` blocks to the conversation by hand. I just found `add_tools` and `remove_tools` on the Anthropic Ruby SDK's beta tool runner. Can I add a tool with my own block and later drop it with `remove_tools`?*

Don't combine them on the same tool. For any given tool, use either the `#add_tools` / `#remove_tools` methods or `tool_addition` / `tool_removal` blocks that you append yourself, not both. A tool you added with your own `tool_addition` block should be removed with your own `tool_removal` block.

If you choose the methods for a tool, they send the change as a message for you. They need `betas: ["inline-tools-2026-09-15"]` on `client.beta.messages.tool_runner`, since the runner doesn't add that beta.